Structured outputs in the Claude API is the name for a pair of features. JSON outputs, set with `output_config.format`, control the format of Claude's response. Strict tool use, set with `strict: true` on a tool, holds the inputs that Claude sends to that tool to the tool's schema. The first feature acts on what Claude answers, and the second acts on how Claude calls tools.